Keeping the best of five seeds can hide how consistent a prediction was. In the Binder Gauntlet back-test on PD-L1, fast and full ESMFold2 were consistent: any binder they recognised was placed on all five seeds. Natural PD-1's ipSAE interface confidence of 0.85, by contrast, came from a single seed against four at 0.01; BMS-936559 light–linker–heavy also relied on one seed, and avelumab's two orientations on two seeds and one seed, the others near zero. Those fragile values all came from Protenix.